A commercial or Medicare Advantage plan may have payer-specific policies that differ from the ones Anthropic's prior-auth skill finds, because the skill, published in anthropics/healthcare, takes its coverage policies from Medicare LCDs/NCDs. Reviewers are told so during intake: once the CMS Coverage MCP Connector has completed its policy search, Claude is instructed to show this caveat to the user. The skill refers to the message as a contextual limitation notice.